Building a financial dashboard by hand, with Profit & Loss statements, balance sheet analysis, cash flow tracking and KPI visualizations, typically takes hours. According to a Claude Cookbook notebook on financial applications (October 15, 2025), Claude can generate such a workbook across several sheets, with the formulas, formatting and charts already in place. The notebook uses `claude-sonnet-5-5` and a beta API request, and the feature doing the work is the Excel Skill, requested as `xlsx`.